An agent on Claude Managed Agents can pick up skills without any `skills` field in its definition: when a repository is mounted, skills in its root `.claude/skills/` directory are discovered as the session starts. Lifecycle rules apply, namely a skill cap, a single scan and lazy nested discovery. These rules, the layout expected by the scanner and the read-then-follow protocol are taught in anthropics/claude-cookbooks by `CMA_use_skills_from_a_repo.ipynb`.